Code that exercises a deprecated Model Context Protocol (MCP) feature should see a warning at run time, delivered through something idiomatic such as a configurable logger, Node.js's `process.emitWarning`, or Python's `DeprecationWarning`. This expectation starts when the revision making the feature Deprecated is released as Current, and it falls on Tier 1 MCP SDKs. Consistently failing to surface a Deprecated feature exposes such an SDK to tier relegation.